A folder of quarterly PDFs has to reach the Files API before a solar-installer's analytics demo, and the developer does not want to work out the commands and write a loop for a one-time job.

Claude Code can run the `ant` CLI on his behalf. The requirement is that the CLI is installed and authenticated. He can then ask in plain language: "Upload every PDF in `./reports` to the Files API and print the resulting IDs."

Claude Code runs the `ant` commands, parses their structured output and uses the results to complete the request, so no custom integration code is required. Other Claude API resources can be handled the same way, with requests such as "List my recent agent sessions and summarize which ones errored" or "Pull the events for session `session_01...` and tell me where the agent got stuck."